A firewall in front of a Zoom Windows Meeting SDK app has to pass media on UDP ports 8801-8810 and outbound HTTPS on port 443 to `*.zoom.us`, with `*.zoomgov.com` added for government use. A proxy requiring authentication is acceptable only when it has been configured. The Zoom plugin's troubleshooting guide presents these as required rules and says which symptoms should prompt a look at them: timeouts during initialization, the meeting error `MEETING_FAIL_NETWORK_ERR`, and the authentication error `AUTHRET_NETWORKISSUE`.